# Choosing a key for List Plugin Shares

List Plugin Shares (`GET /v1/organizations/plugins/{plugin_id}/shares`) reads the shares of a member-owned Plugin through the Plugins API, which is limited to Claude Enterprise organizations without HIPAA readiness enabled. Three key-and-scope combinations are accepted:

| Key | Scope | Condition |
|---|---|---|
| Admin API key | `read:plugins` | None |
| Admin API key | `read:org_audit` | None |
| Compliance Access Key | `read:compliance_org_data` | Only while the Compliance API is enabled |

**Do you need only the organization the key was created in?** Any of the three will do, and `organization_id` can be left off.

**Do you need to read a child organization?** Choose a `read:org_audit` or `read:compliance_org_data` key that was created for all of a parent organization's linked organizations. Pass the child in the `organization_id` query parameter, as a UUID or an `org_`-prefixed ID. A value in another format gets a 400. An organization that is not the parent's child, or that lacks the Plugins API, gets a 404. Keys outside this class may pass only their own organization's ID, and they receive a 404 for any other.

**Does the key have no organization of its own?** Then `organization_id` is required on every call.

**How much traffic will the key send?** The limit is 300 requests per minute, counted for the organization in which the key was created. For a key with no organization of its own, the parent organization's limit applies. All Plugins API `GET` and validation requests draw on that same allowance.